Kenji, a site reliability engineer at a food delivery startup, is switching his collector to a different port. Months ago he gave the Claude span export a separate URL for traces, and that URL still names the old port.

Both URLs have to move together. In the Claude API, the export is a telemetry destination, edited with the beta endpoint `POST /v1/organizations/telemetry_destinations/{destination_id}`. When a destination has a `traces.endpoint_url`, any update that changes the hostname or port of `endpoint_url` must also set `traces.endpoint_url`, either to a URL with the new hostname and port or to `null`. The same change removes every registered header, so Kenji resends them in that request.

```json
{
  "endpoint_url": "https://collector.example.com:8443",
  "headers": {"x-collector-token": "TOKEN"},
  "traces": {"endpoint_url": null}
}
```